**How do I change a Managed Agents session that already exists? Do I have to make a new one?**

You don't need a new session for the supported changes. The Claude API has a beta Managed Agents endpoint called Update Session, and you call it as `POST /v1/sessions/{session_id}`. The path parameter `session_id` is a string that tells the API which existing session you want to modify. For a session whose ID is `sesn_011CZkZAtmR3yMPDzynEDxu7`, the request goes to:

```
POST https://api.anthropic.com/v1/sessions/sesn_011CZkZAtmR3yMPDzynEDxu7
```

The ID belongs in the URL path, while the changes themselves, such as a new `title`, go in the JSON body. The HTTP method is `POST`, even though the call modifies something that already exists.